# Compatibility Sheet: Where Claude Runs Thinking with Tool Use

Thinking with tool use lets Claude reason while it calls tools and reads their results. The feature's status is stable, and it is eligible for zero data retention (ZDR), with restrictions that apply to Covered Models.

## Platforms

Each of these offers the feature as stable:

- Claude API
- Amazon Bedrock, and Amazon Bedrock (bedrock-runtime)
- Claude Platform on AWS
- Claude Models on Google Cloud, in both the Anthropic managed and the Google managed form
- Microsoft Foundry

## Models

Twenty models support the feature. On fourteen of them, any reasoning that happens between tool calls always shows up in thinking blocks.

| Family | Supported, and reasoning between calls is always in thinking blocks | Also supported |
| --- | --- | --- |
| Fable | `claude-fable-5-2`, `claude-fable-5-1`, `claude-fable-5` | |
| Mythos | `claude-mythos-5-2`, `claude-mythos-5-1`, `claude-mythos-5`, `claude-mythos-preview` | |
| Opus | `claude-opus-5-6`, `claude-opus-5-5`, `claude-opus-5`, `claude-opus-4-8`, `claude-opus-4-7` | `claude-opus-4-6`, `claude-opus-4-5-20251101` |
| Sonnet | `claude-sonnet-5-6`, `claude-sonnet-5-5` | `claude-sonnet-5`, `claude-sonnet-4-6` |
| Haiku | | `claude-haiku-5-5`, `claude-haiku-4-5-20251001` |

The middle column describes where reasoning is placed and does not promise reasoning on every request. Claude Opus 5.6, for example, puts its between-call reasoning in thinking blocks, yet Claude determines the need to think again for each request of a loop, so a given response may have no such block. Claude Sonnet 5 and Claude Sonnet 5.5 fall in different columns: both support thinking with tool use, and only Sonnet 5.5 is among the fourteen.